**Glossary: vocabulary of an eval-driven cost search for Claude apps**

These terms belong to a search that uses an eval to lower what a Claude-powered app costs while holding quality equal or better.

**Incumbent.** The configuration (model, prompt, effort) currently in place. A *candidate* is a proposed change to it.

**Adoption gates.** Three tests registered before round 1. The held-out score must fall inside a quality band, the cost must drop past a margin, and the predicted mechanism must be visible in the measurements. One failed gate is enough to turn a candidate away.

**An edit that didn't bite.** A candidate whose predicted mechanism shows up but whose cost merely ties the incumbent's. It is rejected, because the cost gate asks for strictly cheaper beyond the registered margin.

**Substitution.** A cheap model does the work in place of the strong one. This is the way cheap tokens pay.

**Addition.** A cheap helper works beside a strong lead model. This does not pay: the lead burns roughly an order of magnitude in its own tokens to consume the help, as measured on representative benchmark evals.

**Model×effort frontier.** The cost-versus-score trade-off mapped in Step 2 of the search by varying model and effort. Any multi-model topology (a team of models) is held to this bar, phrased as "does this beat what the effort dial gives for free?"

**Checkable artifact.** A visible task output that can be inspected for correctness. It matters because verification carries over between models while capability does not, so tasks that produce one are among the few where testing a team may be worthwhile.